**I've added the `anthropic` crate and tokio. What does the smallest working Rust program that talks to Claude look like?**

With the Rust SDK (beta), you create a client with `Client::from_env()`, assemble the request with a builder, and await the Messages API call. This program sends "Hello, Claude" to Claude Opus 5.6:

```rust
use anthropic::{
    Client,
    types::messages::{MessageCreateParams, MessageParam, Model},
};

#[tokio::main]
async fn main() -> anthropic::Result<()> {
    let client = Client::from_env()?;
    let params = MessageCreateParams::builder()
        .model(Model::ClaudeOpus5_6)
        .max_tokens(1024)
        .messages([MessageParam::user("Hello, Claude")])
        .build();
    let message = client.messages().create(params).await?;
    println!("{}", message.text());
    Ok(())
}
```

`Model::ClaudeOpus5_6` selects the model, `MessageParam::user` builds the user turn, and `message.text()` supplies the text that gets printed. Because `main` returns `anthropic::Result<()>`, the `?` operator can pass errors upward.